**`subTransactionRollupRule` (TRES Finance GraphQL query)**

`subTransactionRollupRule` is the query that the tres-rollup-rules skill, part of the TRES Finance plugin for Claude Code, runs to list an organization's existing rollup rules. A rollup rule consolidates repetitive sub-transactions into one entry per day or month. The query accepts `limit`, `offset` and `status_In`, and it returns `totalCount` plus the rule records.

```graphql
query ListRollupRules($limit: Int, $offset: Int, $status_In: [String]) {
  subTransactionRollupRule(limit: $limit, offset: $offset, status_In: $status_In) {
    totalCount
    results { id name interval startDate endDate nextActivationDate status rule }
  }
}
```

The first call uses `{"limit": 50, "offset": 0}`, and the skill paginates when `totalCount` exceeds 50. Status filter values are title-case, as in `status_In: ["Active"]`.